**The script that kept sending the same request**

Leila left her invoice-sorting script running over lunch. When she came back, it had printed nothing and the log showed the identical request going to Claude again and again, each one paid for.

Her agent loop, the `while True:` code that calls the Claude API and runs the tools Claude asks for, handled only two stop reasons: `end_turn` and `tool_use`. One reply was cut off at `max_tokens`. Neither branch matched, nothing was added to `messages`, and the loop sent the same request again on every pass.

The fix is a final branch that breaks on every other stop reason, `refusal` included. In Python with the Anthropic SDK, it goes after the other two branches:

```python
else:
    # Any other stop reason, such as max_tokens or refusal.
    print(f"Stopped early: {response.stop_reason}")
    break
```

This branch should never be left out of an agent loop.